**Registering a trusted issuer by hand**

Connectors that haven't built express admin setup still need the test workspace to trust the issuer of identity assertions, so the builder registers its URL manually in that workspace. With **Claude-issued** chosen as the identity source, the address to copy is shown in Claude's auto-connect setup as **Issuer URL**. Products that identify workspaces by an ID also supply it to Claude under **Tenant ID**. This manual route applies to Enterprise Managed Auth testing in Claude Team and Enterprise organizations.